The `value` key in `field_values.json`, the file Claude writes to fill a PDF under the anthropics/skills pdf skill, follows particular rules for checkboxes and radio button groups. For a checkbox, Claude uses the field's `checked_value` to check it. For a radio button group, it uses one of the `value` entries in the group's `radio_options` list. Both come from the field list written by `extract_form_field_info.py`. The skill's checkbox example uses "/On":

```
{
  "field_id": "Checkbox12",
  "description": "Checkbox to be checked if the user is 18 or over",
  "page": 1,
  "value": "/On"
}
```